A quality-assurance manager argues in a planning meeting that if engineers deliver twice as much with AI help, her team will face twice as many defects. A colleague asks whether any large company has reported otherwise.

Salesforce's President and CTO, Muralidhar Krishnaprasad, has. Speaking on Office Hours with Boris Cherny, the claude.com series, he said: "In a matter of a month or two we could clearly see the output go up 2x, with quality being higher. It’s not 2x more bugs or 2x more issues." This is his account of Salesforce's own experience, where thousands of engineers run teams of agents with Claude Code. In the same episode, he and Distinguished Architect Richard Pack explain how guardrails let Salesforce ship faster with fewer bugs.